At a logistics company on Claude Enterprise, an operations engineer is writing a cleanup job that takes former contractors out of every group they belonged to. Some of those groups were provisioned by the company's identity provider, and he wonders whether the same call covers them.

It does not. The Claude API's Remove RBAC Group Member endpoint, `DELETE /v1/organizations/rbac_groups/{rbac_group_id}/members/{user_id}`, removes a User from an RBAC Group, but groups with source type `"scim"` are excluded. That source type marks a group provisioned by an identity provider, and the API cannot modify the membership of such a group. His job should therefore leave `"scim"` groups out of its list of removal calls. The endpoint is part of the RBAC Groups API, which only Claude Enterprise organizations can use.